Suppose a prompt for Claude on Google Cloud's Vertex AI has been written, tested, measured for accuracy with evaluations, and optimized, and its results are still below the developer's standards. That is the point at which to consider giving Claude time to reason before it answers. All the earlier steps happen with that reasoning feature switched off, so evaluation results drive the choice. The feature held back until this stage is extended thinking.